A developer choosing OAuth permissions for a Zoom Phone integration has to match each API call to a scope string. Those strings are built from `phone`, then an action (`read`, `write`, `update` or `delete`), then a resource name, most often followed by `:admin` or `:master`, as in `phone:read:line_keys:admin`. Across five endpoint groups, namely Group Call Pickup, Groups, IVR, Inbound Blocked List and Line Keys, no endpoint lacks either the `:admin` or the `:master` form. The endpoint-to-scope tables live in the Granular OAuth Scopes reference, `skills/oauth/references/granular-scopes.md`, inside the partner-built Zoom plugin in anthropics/knowledge-work-plugins.